A nightly test suite for a sheet-music transposition service loops over an allowlist of 18 models copied from its Claude API setup. The team is adding two more targets, Claude Models on Google Cloud (Google managed) and Microsoft Foundry (hosted on Anthropic), and wonders whether the allowlist carries over. The tests check that easy key changes return quickly and hard ones get reasoning.

What they exercise is adaptive thinking, where Claude determines for each request whether to think and how much. For the Messages API, both new platforms list the same models as the Claude API with one omission: Claude Mythos Preview. That leaves 17.

The developer removes Claude Mythos Preview from the allowlist for those two targets and keeps everything else, including Claude Mythos 5.2, Claude Mythos 5.1, and Claude Mythos 5.